A team that wants Claude's incident investigations to follow its own process and report formats can keep them in a runbook doc or repo, either as a CLAUDE.md or as a doc describing them. Once the team agrees to an import, that doc is read first in every investigation and takes precedence over built-in defaults, including report templates. The one limit is safety rules, which can never be overridden. The question about importing comes from `oncall-init`, the setup skill in the claude-tag-oncall Slack plugin, when it finds such standing instructions.